**Q: I've got a coordinator agent, and I expected its roster to be a list of agent IDs. Why are the entries objects, and why does one have only a model?**

A Managed Agents `multiagent` configuration of `type: "coordinator"` keeps its roster in `agents`, and the roster allows two kinds of entry. An agent reference (`type: "agent"`) has an `id` and an integer `version`; it is an agent that the coordinator may spawn as a session thread, resolved to one specific version. An advisor entry (`type: "advisor"`) has only a `model`, the model that the session's primary thread may consult mid-turn.

```json
{
  "type": "coordinator",
  "agents": [
    {"type": "agent", "id": "...", "version": 2},
    {"type": "advisor", "model": "..."}
  ]
}
```

This shape comes back from the Claude API's beta `POST /v1/agents` endpoint, which requires `anthropic-beta: managed-agents-2026-04-01`.